**Q: We collect customer feedback through a Jotform form. If I ask Claude something like "what's the average rating this week, and what do people keep mentioning?", which part of Form Creator handles that?**

That request fits the `analyze-submissions` skill. In the Form Creator plugin's Claude marketplace listing, this skill answers questions about what people answered on a form. The examples it gives are counts, averages, ratings, trends, common themes or a summary, and it explicitly includes this week's responses. Your average-rating question matches the averages and ratings examples, and the recurring comments match common themes. A different skill, `list-submissions`, is the one for reading individual entries rather than getting figures or a summary across them.